**How to check a knowledge base draft against the `/kb-article` standards**

The `/kb-article` skill in Anthropic's customer-support plugin (repository anthropics/knowledge-work-plugins) sets structure and formatting standards for the knowledge base (KB) articles it has Claude draft. A reviewer can go through them in four passes.

1. **Look at the wrapper.** The draft should appear under the heading "KB Article Draft" with five fields: Title, Type, Category, Tags and Audience. The full article follows. Publishing Notes close it, listing the originating ticket, conversation or discussion, any existing articles to update, the SME (subject-matter expert) or team to review technical accuracy, and a suggested review date.

2. **Count the five universal elements.** Each article needs a clear, searchable title that describes the outcome or problem and avoids internal jargon. It also needs a 1-2 sentence overview saying what is covered and for whom, a body suited to the article type, links to related articles, and metadata (category, tags, audience, last updated date).

3. **Match each format to its job.** H2 and H3 headers break content into scannable sections. Sequential steps go in numbered lists and non-sequential items in bullet lists. Bold marks UI element names, key terms and emphasis. Commands, API calls, error messages and configuration values belong in code blocks. Comparisons, options or reference data belong in tables, and warnings, tips and important caveats belong in callouts or notes.

4. **Measure length and focus.** Paragraphs stay short, 2-4 sentences at most. Each section carries one idea, and any that covers two topics gets split.